**Q: Someone in our org asked for a higher spend limit, and I'd love to say yes from my Go admin tool. Can Anthropic's SDK do that?**

Yes. The Anthropic Go SDK (anthropic-sdk-go) provides `client.Organization.SpendLimits.IncreaseRequests.Approve` for approving a spend limit increase request. It needs three arguments: a `context.Context`, the request's ID as a string, and a body of type `anthropic.OrganizationSpendLimitIncreaseRequestApproveParams`. The call POSTs to /v1/organizations/spend_limit_increase_requests/{spend_limit_increase_request_id}/approve. What comes back is a dedicated response type, `*anthropic.OrganizationSpendLimitIncreaseRequestApproveResponse`, along with an `error`, so declare your variables for that type and not for `*anthropic.SpendLimitIncreaseRequest`.

```go
// body: anthropic.OrganizationSpendLimitIncreaseRequestApproveParams
resp, err := client.Organization.SpendLimits.IncreaseRequests.Approve(
	ctx, spendLimitIncreaseRequestID, body,
)
```